**I'm sizing up the work for a Zoom Contact Center integration. How big is the API surface for queues, recordings and regions, and where do the calls go?**

The Contact Center API reference in the partner-built Zoom plugin (in the GitHub repository anthropics/knowledge-work-plugins) groups endpoints by tag. It lists 35 operations under Queues, 4 under Recordings and 7 under Regions. Every one of those paths begins with `/contact_center/`, and the base URL is `https://api.zoom.us/v2`. Listing queues, for example, is this call:

```
GET https://api.zoom.us/v2/contact_center/queues
```

Queues is the largest of the 25 tags in that reference, which covers 278 operations in total.